**Grading a Claude Code plugin eval with a rubric and a two-of-three vote**

Qualities that a pattern match can't capture, such as whether an explanation is complete, can be scored in a Claude Code plugin eval by a second model acting as judge. The judge applies a written rubric in three votes, and two or more PASS votes make the check pass. In a Markdown grader file the rubric is simply the text below the frontmatter; in `case.yaml` it goes in `criteria`. `focus` picks what gets judged. Under `claude plugin eval` (v2.1.269 or later) this grader is `type: llm`.

```yaml
graders:
  - name: explains-change
    type: llm
    focus: last_message
    criteria: The reply explains each change it made.
```